**Error codes by release date: Go SDK 2.13.0, 2.16.0 and 2.18.0**

On 2026-11-30, workspace updates gained one error code and the Admin API gained another: `user_profile_cleared` and `api_key_requester_unconfirmed` respectively, both in version 2.16.0 of the Anthropic Go SDK. Ten days earlier, on 2026-11-20, version 2.13.0 had introduced `image_dimensions_too_large`. A few days later, on 2026-12-03, version 2.18.0 brought `organization_url_fetch_disabled`.